**Input tokens climbing each time Claude fetches a page**

When a cost profile of a Claude API application shows that fetched web pages account for a large part of input, boilerplate is a likely contributor, because a page carries more than the content a task needs. Stopping that boilerplate before it enters the context reduces the input tokens each fetch adds. The web fetch tool provides this through dynamic filtering, which is the lever to reach for with fetched pages.